**Different message colors in light mode and dark mode (Claude Code mods)**

When chat bubbles in the Claude Desktop app's Code tab should look one way in light mode and another in dark mode, a Claude Code mod edits the theme returned by `makeColors`. The light values go in `inputs.light` and the dark values in `inputs.dark`. Your own bubble uses `bg-user-message` and its words use `text-user-message`; Claude's replies use `bg-assistant-message` and `text-assistant-message`. One thing can override them: a `style` object whose `UserMessage` or `AssistantMessage` key sets `color` or `backgroundColor`. Delete those two properties from the matching key before adding the per-mode colors.